**Q: Once coding starts, isn't plan.md just scratch work we can let go stale?**

No. In Anthropic's AI-native SDLC playbook (August 2026), plan.md is the implementation plan an engineer approves in Claude Code's plan mode, and once committed it joins the audit trail. The PR review play in Stage 5 (Deploy) checks the eventual diff against it.

The playbook says that with a solid plan, implementation is often a single pass. When implementation does depart from the plan, it says to update plan.md in the same commit, and it suggests considering a hook to enforce synchronization between the plan and the implementation.